`identity_token_provider=fetch_google_identity_token` passes the function itself, without calling it, to the Anthropic Python SDK for Workload Identity Federation on Google Cloud. The function takes no arguments and returns a Google identity token for the audience. Three IDs are read with `os.environ[...]`, and `workspace_id` uses `os.environ.get`.

```python
import os
import anthropic
import google.auth.transport.requests
import google.oauth2.id_token
from anthropic import WorkloadIdentityCredentials

AUDIENCE = "https://api.anthropic.com"


def fetch_google_identity_token() -> str:
    request = google.auth.transport.requests.Request()
    return google.oauth2.id_token.fetch_id_token(request, AUDIENCE)


client = anthropic.Anthropic(
    credentials=WorkloadIdentityCredentials(
        identity_token_provider=fetch_google_identity_token,
        federation_rule_id=os.environ["ANTHROPIC_FEDERATION_RULE_ID"],
        organization_id=os.environ["ANTHROPIC_ORGANIZATION_ID"],
        service_account_id=os.environ["ANTHROPIC_SERVICE_ACCOUNT_ID"],
        workspace_id=os.environ.get("ANTHROPIC_WORKSPACE_ID"),
    ),
)
```